**If I turn off local schema validation in the Claude Java SDK, does nothing check my structured outputs schema anymore? And what's the syntax?**

Something still checks it: the Claude API validates the JSON schema when it receives the request. What you disable is only the SDK's own check, which `outputConfig` normally runs without sending a request. The option is meant for compatibility issues, such as an outdated SDK rejecting a schema that the API accepts.

Import `com.anthropic.core.JsonSchemaLocalValidation` and pass `JsonSchemaLocalValidation.NO` as the second argument:

```java
import com.anthropic.core.JsonSchemaLocalValidation;

static class BookList {
    public List<String> books;
}

void main() {
    StructuredMessageCreateParams<BookList> createParams = MessageCreateParams.builder()
        .model(Model.CLAUDE_OPUS_5_6)
        .maxTokens(2048)
        .outputConfig(BookList.class, JsonSchemaLocalValidation.NO)
        .addUserMessage("List some famous late twentieth century novels.")
        .build();
}
```